**Creating a Claude client in Python without passing the key**

A Python program that already has its Anthropic key in the `ANTHROPIC_API_KEY` environment variable does not have to hand the key to the Claude client, since reading it from there is the default behavior of `anthropic.Anthropic`. The Claude Cookbook guide "Retrieval augmented generation" (July 2, 2024) writes the argument out anyway:

```python
import os
import anthropic

client = anthropic.Anthropic(api_key=os.getenv("ANTHROPIC_API_KEY"))
```

Leaving out `api_key` yields a client that authenticates with the same key:

```python
client = anthropic.Anthropic()
```